**This is my first time doing this. I assumed I'd paste our cloud ID into Anthropic's portal and be finished. Is there more to it?**

Entering the ID is only the first part. Linking an AWS account, Google Cloud project, or Azure subscription to an Anthropic organization involves three things:

1. Identify the account by entering its ID in the Verification Portal.
2. Grant verification access. An admin of the account runs a short setup in your cloud, and Anthropic gets read access that differs by cloud and that you can remove later.
3. Verify. The portal checks the result, and the account then shows as Linked.

Check for reasons to wait before starting, because only Anthropic can unlink an account. If the account already has zero data retention (ZDR) or a data retention exemption, or you offer end customers ZDR, contact your Anthropic account team first.